**`finish_reason: "length"` always means the token cap was hit, right? My Claude extraction call through the OpenAI SDK reports it even with a generous limit.**

Not always. With `response_format` in Anthropic's OpenAI SDK compatibility layer, that value has a second possible meaning on models later than Claude 5.5: the response doesn't match your schema. Truncated or absent JSON remains the other possibility.

Treat it in two stages. First discard the output and resend with a higher `max_tokens` or `max_completion_tokens`. If `"length"` comes back again, quit resending and look for a disagreement between prompt and schema. An example is a prompt that asks for a `total` key while the schema defines `amount`. Both should ask for the same keys and values.